**When is it safe to strip `clear_at` from an old system message? I've seen advice both ways.**

It depends on who wrote the history. In the Claude Messages API, `clear_at: "next_user_message"` (beta header `mid-conversation-system-clear-at-2026-08-21`) makes a system message stop rendering after a later user message. In history you write yourself, such as few-shot examples or a transcript from another system, such a message with an assistant turn and a user message after it never reaches the model. Leave `clear_at` unset so that it renders on every request, or leave the message out.

That freedom ends when you resend a conversation with the thinking blocks Claude returned. Every message must then stay exactly as it was, `clear_at` included.